**Two betas in EFS onboarding, one for each request**

Creating an end customer's Enterprise Frontier Safeguards (EFS) user profile and linking it to an Amazon Bedrock project call for different beta values, passed in different ways in the Anthropic Python SDK. Profile creation has its own method, `client.beta.user_profiles.create`, which takes `betas=["platform-efs-attestation-2026-11-05"]`. The link to `bedrock_workspaces` lacks an SDK method and is sent as a custom request through `client.post`:

```python
path = f"/v1/user_profiles/{profile_id}/providers/aws/bedrock_workspaces"

link = client.post(
    path,
    cast_to=object,
    body={
        "workspace_arn": project_arn,
        "application_token": os.environ["APPLICATION_TOKEN"],
    },
    options={"headers": {"anthropic-beta": "user-profiles-bedrock-workspaces-2026-10-21"}},
)
```